**Design note: managed policy for Claude Desktop sessions behind a gateway**

**Goal.** Claude Desktop, acting as the embedding host for Claude Code, should pass a gateway's egress allowlist to the sessions it launches, while the administrator's policy stays on top.

**Choice.** The managed key `parentSettingsBehavior` controls this. Its usual default, `"first-wins"`, lets Claude Code ignore host-supplied settings once an admin source supplies the policy. `"merge"` places the host's settings under the admin tier through a filter that keeps restrictive keys. In a Claude Desktop Code tab session where a gateway's `code` settings apply, `"merge"` is already the default. Other cases need it set explicitly:

```json
{
  "parentSettingsBehavior": "merge"
}
```

**Caveat on loosening.** Under `"merge"`, permission allow rules and sandbox allowlists from the host get through as well. Setting the `allowManaged*Only` locks stops that.

**Interaction with `policyHelper`.** A `policyHelper` is an executable that computes managed settings at startup. Once it emits a `managedSettings` object, that object is the managed source for the run, and Claude Code doesn't merge parent (host) settings. It also takes cross-source keys from the helper's output and ignores the MDM, file and HKCU sources, apart from keys such as `forceRemoteSettingsRefresh`, `enforceAnthropicSignIn` and `inferenceIdpOidc` with its gateway address. A design that depends on host settings therefore conflicts with a helper that emits `managedSettings`.

**Desktop-only keys.** `sshHostAllowlist`, `disableDesktopLocalSessions` and other keys that only Claude Desktop uses are read without running the helper, and they count as unset if the helper alone emits them. They go in the MDM policy or managed settings file that names the helper.